A packaging engineer must ship an agent's network proxy as one file. One group of servers should receive a self-contained program, while another already has Node and only needs a script to run.

Anthropic's Sandbox Runtime (srt), in the GitHub repository anthropics/sandbox-runtime, has a build command for each case for `srt-proxy`, its standalone HTTP proxy:

```sh
bun run build:srt-proxy
bun run build:srt-proxy-node
```

The first compiles a single executable, with autoloading of `.env`, `bunfig.toml`, `tsconfig.json` and `package.json` turned off, so the binary doesn't pick those files up automatically. The second builds a single-file Node bundle, which suits the servers that run Node; the proxy needs Node 22.12 or later. If the executable will be used with `--parent-proxy`, the Bun that built it must be 1.4.4 or later.